**Federation issuer operations in the Claude platform's beta organization API**

The federation issuers resource of the Claude platform's beta organization API has five operations: Create Federation Issuer, List Federation Issuers, Get Federation Issuer, Update Federation Issuer and Archive Federation Issuer. All five sit under one base path:

```
/v1/organizations/federation_issuers
```

Create and List use the base path itself. Get, Update and Archive extend it with a `{federation_issuer_id}` segment that identifies a single issuer, and Archive adds a final `/archive` segment after that ID.